For the Message Batches API, the 1-hour cache is typically the better prompt caching lifetime than the 5-minute cache, and it can help improve cache hits. The reason is timing: it is common for Claude batch requests to take between 5 minutes and 1 hour to complete. Even with the longer lifetime, hits in a batch remain best-effort, because the requests can be processed concurrently and in any order.